**What can be cached in a Claude request that uses citations**

Repeated questions about one long document are a good case for prompt caching in the Claude API, including when answers carry citations. The cacheable part is the document that citations point to. Citation blocks produced in a response are not directly cacheable. Later requests that send the same document draw on the cached copy, and responses can still include citations. To get this behavior, put `cache_control` on the top-level document content blocks of the request.